**Q: What skills come with Atlan's AEO plugin for Claude?**

Atlan's "AEO Skills: AI Visibility Audit and Reports", a Claude marketplace plugin for answer engine optimization (AEO), includes six skills:

- `aeo-audit` audits one page of your own site.
- `ai-citation-tracker` tracks whether AI answer services cite your site or name your brand.
- `ai-crawler-check` checks which AI crawlers your robots.txt allows.
- `ai-visibility-setup` sets up tracking, with a watchlist of pages and questions.
- `daily-ai-visibility-report` rechecks the watched pages and says what changed.
- `weekly-ai-visibility-report` reports each week on citations and brand mentions.

Two of the six are recurring reports, one daily and one weekly.